**Claude Code's WebSearch tool and encrypted search blocks**

WebSearch, Claude Code's own search tool, records its results as plain text. Encrypted web-search blocks, which belong to the Claude API's hosted web search tool, therefore usually enter a Claude Code conversation another way: through a proxy or LLM gateway that ran hosted web search itself. If you run Claude Code behind such a proxy or gateway and get a decryption error like ``Invalid `encrypted_index` in `text` block``, report it to whoever operates that service.